**A 400 from a gateway with a Bedrock guardrail**

A client that gets a 400 from the Claude apps gateway on `/v1/messages` should check its request body if the request went to an Amazon Bedrock upstream with a guardrail. Once an administrator has set the `guardrail` block on that upstream in `gateway.yaml` (supported from Claude Code v2.1.281 on the gateway server), the gateway turns away requests carrying an `amazon-bedrock-*` body field. One example of such a field is `amazon-bedrock-guardrailConfig`.